**What does `remote_sessions_not_enabled` mean on a Claude Tag Bundle request?**

The code signals that your Claude organization isn't enabled to run Claude's sessions in the cloud. For such an organization, a request that adds to a Bundle through the Claude Tag API can return `403` with `remote_sessions_not_enabled`. The API is in beta and is available to Claude Enterprise organizations only.

Adding covers new repositories and plugins, plus adding or updating a credential or domain entry. A request that only removes is allowed, but one that both adds and removes is refused whole when the restriction applies. Your Anthropic account team can say what the organization can change.